A branch that rewrites session handling is ready to merge at Oyelaran's ticketing company. He wants the closest possible security reading of it and accepts a longer wait and a higher cost.

The Claude Security plugin for Claude Code has a more thorough form of change scan, its scan of a diff such as a branch. Where he would normally name a scan effort such as `high`, he replaces it with `--change-scan-effort high`:

```text
/claude-security scan my branch --change-scan-effort high
```

More agents read the change than at `high` scan effort. As a result, the scan takes longer and costs several times as much. The report also reaches beyond the branch: it lists vulnerabilities that are older than the change, so Oyelaran may see findings that his rewrite didn't introduce.